**What kicks off the MCP Registry publish workflow? Every push to main?**

No, ordinary branch pushes don't start it. The example GitHub Actions workflows for publishing a Model Context Protocol server to the MCP Registry trigger when you push a git tag beginning with `v`, such as `v1.0.0`. The job runs on the `ubuntu-latest` runner:

```yaml
on:
  push:
    tags: ["v*"] # Triggers on version tags like v1.0.0

jobs:
  publish:
    runs-on: ubuntu-latest
```

Both the OIDC and the PAT authentication examples share this trigger and runner, so pushing a version tag is what releases your server in either setup. The registry itself is currently in preview.